Changing the model in a Messages API call, say from Claude Fable 5.2 to Claude Opus 5.6, doesn't change how a configured Claude Platform workspace treats that call. All requests to all models in the workspace are handled under the same arrangement once it has taken effect, because the unit it attaches to is the workspace. That arrangement is Enterprise Frontier Safeguards (EFS), Zero Data Retention in beta for eligible organizations. EFS leaves out data that features store for their own use, such as Files API uploads and Batch API results.